**I'm new to this and about to run my first investment analysis in Claude. Should I set anything up before typing prompts?**

Set up a workspace first. Create a project in Claude for the analysis, then upload any reference documents you have, such as previous analyses or style guides. Doing this before you begin maintains context and keeps the work organized.

Also confirm that the data integrations you need are enabled. Claude's financial analysis workflows, such as the investment memo and the competitive analysis presentation, assume both a project workspace and working integrations like Daloopa and S&P Global. Each provider's data may require a separate subscription or API key from that provider.